**Q: I think the C++ `UsageTracker` in the Zoom plugin's billing guide uses a flag to tell who has left a Video SDK session. Have I got that right, and how does it total the minutes?**

You have. The tracker, from the partner-built Zoom plugin in anthropics/knowledge-work-plugins, keeps a `std::map` from user ID to a `ParticipantUsage` struct holding a name, `joinTime`, `leaveTime` and a `hasLeft` flag, with times taken from `std::chrono::system_clock`. `calculateTotalMinutes()` uses `leaveTime` as the end when `hasLeft` is true and the current time when it is false. Each duration is cast with `duration_cast<std::chrono::minutes>` and added to the sum.

```cpp
double calculateTotalMinutes() {
    auto now = std::chrono::system_clock::now();
    double totalMinutes = 0;
    
    for (const auto& [id, participant] : participants) {
        auto endTime = participant.hasLeft ? participant.leaveTime : now;
        auto duration = std::chrono::duration_cast<std::chrono::minutes>(
            endTime - participant.joinTime
        );
        totalMinutes += duration.count();
    }
    
    return totalMinutes;
}
```